**Where MCP Inspector load tests run**

MCP Inspector load tests against a Model Context Protocol (MCP) server can be started from three places. The first is the web client, the graphical inspector in the browser that `npx @modelcontextprotocol/inspector` launches by default. The second is the CLI client, a scriptable, machine-readable client selected with `--cli`. The third is `mcpdo`, an experimental connection client that connects to a server once and keeps the connection open across many commands. All three come in the `@modelcontextprotocol/inspector` package.